`/pay-the-bills`, `/close-month` and `/plan-payroll` are examples of skills in Claude's Small Business plugin that run a few of the plugin's other skills in sequence. A skill is a set of instructions for a specific task. Between steps, these skills ask for the user's decision. The result is that a bigger job is still one ask: `/plan-payroll`, for instance, runs `cash-flow-snapshot`, `invoice-chase` and `payroll-prep`.